**`oidc.ca_cert_pem` (Claude apps gateway)**

`ca_cert_pem` in `gateway.yaml` holds the PEM-encoded certificate authority (CA) certificate itself, not a path to a file. For requests to the identity provider only, the Claude apps gateway uses this certificate in place of all other trusted CAs. It is meant for Keycloak or Dex behind corporate PKI. To load a mounted file, use the `${file:...}` form, which resolves to the file's contents at boot.

```yaml
oidc:
  ca_cert_pem: ${file:/etc/gateway/idp-ca.pem}
```